**Namespacing in Claude tool names**

Namespacing is the practice of starting a tool's `name` with the service that it belongs to, as in `github_list_prs` or `slack_send_message`. It is recommended when the tools defined for the Claude API span multiple services or resources. The prefix keeps tool selection unambiguous as the library grows, and it is especially important when using tool search.